Customer-owned storage is the part of Enterprise Frontier Safeguards (EFS) in which an organization supplies its own storage bucket. Anthropic's systems use that bucket in two directions. They write the organization's Sealed Safety Data to it, and they read the data back in order to run automated safety monitoring, the automated check of prompts and responses for misuse.